"Did someone edit the prompt?" asks the product manager of a property-management assistant, comparing old transcripts with new ones. Nobody did. The team only upgraded to one of Claude's latest models, and the replies now sound plainer, skip the congratulatory status notes and sometimes end without a recap.

That matches how Claude's latest models communicate compared to previous models: more concisely and more naturally. They are more direct and grounded, giving fact-based progress reports rather than self-celebratory updates. They are more conversational, slightly more fluent and colloquial and less machine-like. They are also less verbose, and might leave out a detailed summary for efficiency unless prompted otherwise.

If property managers rely on the recap, the prompt should request one. Individual models can depart from these defaults. Claude Opus 5, for example, can write long user-facing responses, so the team should check the prompting guide for the model it deployed.